A technical writer at a hardware company suspects that the onboarding guide for new engineers still describes a retired build process. She also needs a new page explaining its replacement. The company's guides live in the YouTrack knowledge base, its collection of articles.

Claude can help with both jobs through the YouTrack plugin from the Claude marketplace, which includes four tools for knowledge base articles: `create_article`, `get_article`, `search_articles` and `update_article`.

They map onto her work directly. To locate the old guide, Claude has `search_articles`, and `get_article` retrieves it. The outdated steps can be revised with `update_article`, and the new page can be written with `create_article`. These article tools sit in the same plugin as the tools for issues and time logging, and the plugin requires automatic OAuth client registration in YouTrack.